# Profiles and environment credentials: which one `ant` sends

A profile is a named, stored sign-in for the `ant` CLI. A shell can also hold a credential in `ANTHROPIC_API_KEY` or `ANTHROPIC_AUTH_TOKEN`. When both exist, the way you selected the profile determines what reaches the Claude API.

There are three ways to select one. It can be the active profile, it can be named in `ANTHROPIC_PROFILE`, or it can be passed with `--profile`. The first two lose to the environment: with either credential variable set, API requests carry that credential, and `ant` writes a note to stderr explaining it.

The flag behaves differently in the latest version of `ant`. A request made with `--profile` ignores both variables, so the flag is how you use a profile without unsetting anything. Such a request also discards any `Authorization` or `X-Api-Key` line that appears in `ANTHROPIC_CUSTOM_HEADERS`.

Unusable profiles follow these rules in the latest version:

| Profile state | How it is named | Result |
|---|---|---|
| Doesn't exist | `--profile` | Request fails |
| Doesn't exist | `ANTHROPIC_PROFILE`, neither credential variable set | Request fails |
| Doesn't exist | `ANTHROPIC_PROFILE`, a credential variable set | The missing profile doesn't cause a failure |
| Signed out, no federation settings | `--profile` | Request fails |

One condition sits over the flag's behavior and the whole table: no key or token is piped to the command. Piping is how `--api-key-stdin` works. It takes the piped key in place of the usual one for a single run, and these profile rules don't govern a run of that kind.